**Administrator's checklist: approvals, credentials and managed settings in Claude Code 2.1.257**

Use these items when reviewing what Claude Code 2.1.257 changed for an organization's deployment.

- [ ] **Review the Containment Escape rule.** Auto mode is the permission mode that approves actions automatically, and it gained this rule in 2.1.257. Cloud metadata-credential fetches, egress evasion and cross-tenant reach lost their automatic approval. The exception is an environment that marks them as expected.

- [ ] **Tell users about the artifact prompt.** Cowork and claude.ai cloud sessions now always ask before reading an artifact that is not the user's own. The question appears even in auto mode.

- [ ] **Note what MCP logs now hide.** An MCP server's URL or request headers can carry credentials. MCP connection and OAuth debug/error logs redact those credentials as of this version.

- [ ] **Account for wider certificate checks.** The managed settings fetch already verified the Claude apps gateway's pinned TLS certificate. Version 2.1.257 extended the same verification to gateway sign-in requests and token refresh requests.

- [ ] **Recheck merged sandbox values.** Under `managedSourcesBehavior: "merge"`, Claude Code used to combine the values that managed sources gave for `sandbox.credentials.awsPairs` and `sandbox.ripgrep`. It now takes each key whole from the highest managed source that sets it, so a lower source's value is not added in.